While reviewing a colleague's pull request, Fatima spots a tool definition copied from an Anthropic example with blank strings where the explanations should be. Her colleague says the official sample looked that way, so it must be fine.

The sample comes from the Claude Cookbook "Tool evaluation" notebook (Python, September 10, 2025), and the comments beside those blanks say otherwise. The calculator's tool-level description and the description of its `expression` parameter are both empty, and each is flagged:

```python
"description": "",  # An unhelpful tool description.
```

```python
"description": "",  # An unhelpful schema description.
```

The notebook's evaluation asks the agent to critique tool descriptions and parameter documentation, and this calculator is the tool it runs against. Fatima can point to those two comments and ask for both fields to be filled in before merging.